**Q: Our repo has several subprojects. Do all Claude Code skills need to sit in one top-level `.claude/skills` folder, or can a subfolder have its own?**

A subfolder can have its own. Claude Code 2.1.6, released January 13, 2026, added automatic discovery of skills from nested `.claude/skills` directories.

A layout like this fits the feature:

```
my-repo/.claude/skills/
my-repo/frontend/.claude/skills/
```

The condition is that discovery happens when working with files in subdirectories. In the example, the skills in `frontend/.claude/skills` are discovered automatically when Claude Code works with files in that subdirectory. This lets you keep a subproject's skills next to its code instead of gathering everything in the top-level folder.